**I already chat with Claude all day and it helps. Why would I bother learning the agentic stuff?**

A chat has a built-in limit, as Claude Academy's AI Fluency for Scientists (beta) explains: you direct each step, so the AI saves you time only while you are present. The course section called Learn to work agentically teaches you to hand over an entire workflow and to judge whether the result can be trusted. You finish that section with two things: a tested skill that does part of your work the way you would do it, and an agent that reports on your field every week.